On Bedrock, Vertex or Foundry, a Claude Code user with a pinned default model may need to override the detection of that model's effort and thinking capabilities. Version 2.1.84, dated March 26, 2026, supplied environment variables for this: `ANTHROPIC_DEFAULT_OPUS_MODEL_SUPPORTS`, `ANTHROPIC_DEFAULT_SONNET_MODEL_SUPPORTS` and `ANTHROPIC_DEFAULT_HAIKU_MODEL_SUPPORTS`. Changing how a model is labeled in the `/model` picker is handled by the related `_MODEL_NAME` and `_DESCRIPTION` variants from that release.